At 80 columns and at 120 columns, the only terminal widths the authors tried, the pane was placed successfully, so the fallback for a terminal that can't place one remains untested. That fallback moves the replay into the band above the Claude Code prompt. It belongs to Replay Theater, the mod in anthropics/claude-code-playground for stepping through Claude's file edits.